At every launch of Claude Desktop, and while the app keeps running, a device in an Enterprise Admin Console deployment of Claude Desktop 3P needs one host beyond those on the Firewall rules list, separate from the hosts used at sign-in. The same host also receives usage analytics reports. Network administrators should allow it in the firewall: `api.anthropic.com`.